Half the product descriptions in a furniture retailer's catalog were rewritten, the rest were untouched, and the import script had marked the job complete because the agent's session had gone quiet.

The retailer uses Claude Managed Agents (beta), where an agent can start a workflow run: the server's background execution of a program that coordinates many agents. A session can go `idle` while such a run is still open, so idleness proves nothing about completion. A paused run doesn't hold the session in `running`. When the session hits its budget, for instance, it idles with stop reason `budget_reached` and the run stays open.

The script should treat the job as unfinished until the run sends `workflow_run.status_ended`. To get there from `budget_reached`, raise or remove the budget. That resumes the runs the budget paused, unless an interrupt also paused them.